**Installing git on a Mac after Claude Code reports it missing**

On a Mac without git, Claude Code points to one command for installing it:

```bash
xcode-select --install
```

Run that command, and afterwards attempt the failed action a second time. Both instructions come from the error text that Claude Code shows in this situation, which reads in full: `git is not installed on this Mac. To install it, run xcode-select --install, then try again.`